`session_id` is the single path parameter of Delete Session (Amazon Bedrock), the Claude API beta endpoint that permanently deletes a Managed Agents session. It is a string holding the unique identifier of the session to delete, and it fills the last segment of the path:

```
DELETE /anthropic/v1/sessions/{session_id}
```

No other path parameter exists for this endpoint.